**Typewriter-style console output from Claude in C#**

*Hi all! Weekend project: a little terminal chat app on the Claude API C# SDK. I'd love the words to appear bit by bit. What goes inside my stream loop so that only the reply text gets printed?*

Put a two-step check on each `RawMessageStreamEvent`. First test whether the event is a content block delta, meaning an incremental piece of content. Then test whether that delta holds text, and write it out if so:

```csharp
if (streamEvent.TryPickContentBlockDelta(out var delta) &&
    delta.Delta.TryPickText(out var text))
{
    Console.Write(text.Text);
}
```

`streamEvent` is the loop variable of your `await foreach` over `client.Messages.CreateStreaming(parameters)`. Events that fail either check are skipped, so only streamed text reaches the console as it arrives.